**Declaring the computer use toolset on 5.2 models**

The `computer_toolset_20260801` toolset provides computer use on Claude Fable 5.2 and Claude Mythos 5.2. Its `tools` entry has no `name` or display dimensions, and the beta header used with the earlier tool is dropped:

```json
{"type": "computer_toolset_20260801"}
```

Adopting it also means updating the agent loop for the toolset. The earlier type, `computer_20251124`, returns a 400 error from both models on every platform except Amazon Bedrock, where it still works.